**Q: I'm embedding a Zoom virtual agent in an iPhone app. Does the Zoom plugin for Claude give an order of operations for the web view?**

Yes. The Zoom plugin, a partner-built plugin in Anthropic's knowledge-work-plugins GitHub repository, has a virtual-agent skill with an iOS concept page called "iOS WKWebView Lifecycle". It lists seven steps:

1. Create the `WKWebViewConfiguration` and `WKUserContentController`.
2. Add user scripts for context injection and bridge handlers.
3. Register message handlers before navigation.
4. Push or present the webview controller with the campaign URL.
5. Process callbacks in `userContentController:didReceiveScriptMessage:`.
6. Route navigation and external links in the WKNavigation delegate callbacks.
7. Remove the message handlers during teardown.